**Why Claude for Manufacturing avoids generic document templates**

An 8D report that a customer requires has a shape fixed by contract, so admitting that a template is missing is treated as better than offering a convincing stand-in. That reasoning leads to a rule that template structure comes only from the plant's own paperwork, with generic versions ruled out. One genuine example is gathered for each of the five controlled documents. The rule and its rationale come from Step 9, "Collect templates," of the `onboarding` skill in the Claude for Manufacturing plugin.